House style at a genealogy startup is camelCase everywhere, so when its PHP developer writes the settings for Claude's hosted workspace, habit pulls him toward renaming every array key. He wants restricted network access with package managers still allowed.

In Claude Managed Agents that workspace is an environment, and its settings go in the `config` argument of `$client->beta->environments->create`. The keys inside this array are snake_case. A cloud environment with limited networking is written like this:

```php
$environment = $client->beta->environments->create(
    name: 'my-dev-env',
    config: [
        'type' => 'cloud',
        'networking' => [
            'type' => 'limited',
            'allow_package_managers' => true,
            'allow_mcp_servers' => true,
        ],
    ],
);
```

Note that `type` appears twice: `'cloud'` at the top level and `'limited'` inside `networking`. The two flags, `allow_package_managers` and `allow_mcp_servers`, sit inside `networking` too. He should keep these spellings exactly, even though SDK named arguments such as `environmentID` use camelCase.